**Why a mod's pane shows stale data**

A variable in a Claude Code mod's module can change while the pane keeps showing the old value. Claude Code has no way to notice that change, and it doesn't refresh drawings on a schedule. What appears at a render site (a pane, the band, or another place a mod draws) is a snapshot from the most recent run of the mod's `ui.render` hook. New props for the site or a new terminal width make Claude Code rerun that hook automatically. After a module variable changes, the mod asks for the rerun with `$.ui.invalidate('ui.render')`.